**Promotional Claude Ship credits**

Claude Ship, the set of GitHub pull request agents made up of Code Review, PR Steward, and Claude Approvals, has promotional credits that eligible Enterprise organizations can claim. The credit terms define which organizations qualify, how much credit is offered, and the dates that apply. They are published at https://support.claude.com/en/articles/17603594-free-code-review-promotional-credits-for-claude-enterprise.